**Handover memo: the travel-planning assistant on Claude Opus 4.6**

To whoever maintains this prompt next,

Expect Claude Opus 4.6 to look around before it acts. It does more upfront exploration than previous models, and the tendency is strongest at higher `effort` settings (`effort` is the API parameter that guides thinking depth). Please don't treat this as a defect, because the early work often improves the final result. The cost is that the model may gather extensive context or chase several lines of research unprompted. Our original prompt, written for an older model, pushed for thoroughness, and that guidance needed tuning.

I made two edits to the tool instructions. The blanket line "Default to using the flight search tool" became a targeted one: "Use the flight search tool when it would enhance your understanding of the problem." I also deleted "If in doubt, use the hotel lookup tool." Tools that undertriggered on previous models are likely to trigger appropriately now, and a line like that causes overtriggering.

Separately, Claude Opus 4.6 in some cases thinks extensively, which inflates thinking tokens and delays the reply. Two remedies exist: explicit instructions that constrain its reasoning, or a lower `effort`, which reduces overall thinking and token usage. I used an instruction:

```text
When you're deciding how to approach a problem, choose an approach and commit to it.
Avoid revisiting decisions unless you encounter new information that directly
contradicts your reasoning. If you're weighing two approaches, pick one and see it
through. You can always course-correct later if the chosen approach fails.
```

I have left `effort` unchanged so far. If the assistant stays overly aggressive with its tools despite the prompt edits, lowering it is the fallback.